A tool that Claude calls may need something the Java program built earlier, for instance an API wrapper or a database client. With the Claude API Java SDK's tool runner (beta), such an object is simply referenced inside the tool's function, because the second argument of `BetaRunnableTool.of` is a lambda. Here the lambda calls `weatherService`, an instance of the application's own class, with the `location` and `unit` fields of the input class `GetWeather`.

```java
static class WeatherService {
    String currentWeather(String location, String unit) {
        return "{\"temperature\": \"20°C\", \"condition\": \"Sunny\"}";
    }
}

// with a WeatherService instance named weatherService in scope
BetaRunnableTool.of(GetWeather.class,
    input -> BetaToolResultBlockParam.Content.ofString(
        weatherService.currentWeather(input.location, input.unit)));
```